Two different questions are asked when a `thinking` block is replayed to a Claude model with preserved thinking, for instance Claude Mythos 5.1. One is whether the conversation ahead of the block is unchanged; the other is whether the model now receiving it is able to read it. Because the Claude API answers them separately, changing models partway through a conversation leaves the compared prefix untouched and should not be reported as an edit. The second question is handled by the model check, which is distinct from the prefix check.